Following a week-long investigation into intermittent timeouts, a platform engineer wants to write up her findings in the same place her team keeps its other investigation documents, and to update the write-up as she learns more. Her team stores those documents as Datadog notebooks.

The Datadog connector listed on Claude's marketplace has four notebook tools: `get_datadog_notebook`, `search_datadog_notebooks`, `create_datadog_notebook` and `edit_datadog_notebook`. The set includes tools named for creating and editing as well as for getting and searching, which fits the connector's stated aim of letting users analyze, investigate and act on Datadog telemetry directly from Claude using natural language. She adds the connector through the listing's "Add to Claude" button and works with notebooks from there.